After finishing the Claude Academy course "Introduction to Model Context Protocol", Tomás drafts a plan for his team's recipe-planning assistant. He budgets time for two builds: a program that offers tools, and the code that connects to that program and uses them. The course project had both, so he assumes every project needs both.

He can probably drop one. The program offering tools is a Model Context Protocol (MCP) server, and the connecting code is an MCP client. Most real-world MCP projects implement either a client or a server, not both. The course builds the two together only so learners can see how they work with each other. Tomás should decide which side his project is on. If his assistant uses tools that a server already provides, he implements the client. If his job is to provide the tools, he implements the server.